**Q: I passed a short commit hash as `ref` to marketplace validation and got `valid: false`, not a 400. Which values are actually rejected?**

On the Validate Plugin Marketplace Repository endpoint (Plugins API, Claude Enterprise organizations without HIPAA readiness enabled), `ref` triggers a 400 only when it is an empty string, runs past 255 characters, contains `..`, or includes a character outside ASCII letters, digits, `.`, `_`, `-`, `+`, and `/`.

Every other value that isn't a 40-character SHA is interpreted as a branch name. Your short hash was looked up as a branch, and when the repository has no branch by that name, you receive a report with `valid: false` instead of a 400. Send the full 40-character SHA to validate a commit.